`read:analytics` is the scope that a Claude Enterprise organization's key must carry to call the Usage and Cost Analytics API (beta), which reports historical token usage and cost. Such a key is made in claude.ai by the primary owner, who turns on the Analytics API first. When a report has to span the child organizations of a parent organization, the `read:analytics` key is created at the parent organization level.